**Links aren't clickable in a terminal that supports them (Claude Code)**

A terminal can handle OSC 8 hyperlinks and still show most Claude Code links as unclickable text, because Claude Code enables most hyperlinks only where it detects support and its detection may not recognize that terminal. The footer's PR or merge request badge and long sign-in URLs appear as links even then. To make the remaining links clickable in such a terminal, give the environment variable `FORCE_HYPERLINK` the value `1`.